A shipping calculator can't use structured outputs, the Claude API feature that makes response text match a JSON schema, so its prompt simply asks Claude Sonnet 5.5 to return the rate as JSON. The parser receives the entire reply and keeps throwing errors. The developer suspects bad answers, but the logs show several lines of arithmetic followed by a correct JSON object.

This is expected. When JSON is requested in the prompt for a task needing a few steps, Claude Sonnet 5.5 often reasons in the response text and puts the JSON last. That JSON is usually right. What breaks is a parser that treats the whole reply as JSON.

Two changes help. She can extract the last JSON value from the `text` blocks. She can also consider `xhigh` effort with adaptive thinking, where Claude Sonnet 5.5 reasons in its thinking and almost always returns only JSON.